**I'm on Max and started a long Claude Cowork task on my laptop back in September. I closed the lid, and when I came back Claude had stopped. Why?**

That was probably a local session. On Pro, Max, and Ultra plans, Claude Cowork tasks that you started on your computer before October 6 are local sessions, and they need the Claude Desktop app to stay open throughout the entire task. If the app was closed or your computer went to sleep, the session may have ended.

For any local session, keep Claude Desktop open and the computer awake until the work finishes. Cowork sessions in the cloud behave differently: they keep running in the background.